The pair `ANTHROPIC_API_KEY` and `ANTHROPIC_AUTH_TOKEN` determines how the Claude Platform SDK and the `ant` CLI authenticate when you manage a Claude Console organization with an `org:admin` token, a short-lived credential for administering the whole organization. As long as `ANTHROPIC_API_KEY` has a value, both clients use that key and pass over the token. Once the key variable is unset and the token is exported, every call from that shell carries the token, no matter which CLI profile is active.

```bash
unset ANTHROPIC_API_KEY
ant auth login --profile admin --admin
export ANTHROPIC_AUTH_TOKEN=$(ant auth print-credentials \
  --profile admin --access-token)
```